Receiving incoming messages and other chat notifications in a Zoom meeting takes two steps in the Zoom plugin's Windows Meeting SDK chat example (anthropics/knowledge-work-plugins). First, the code creates a listener whose class derives from `IMeetingChatCtrlEvent`; the example names its class `MeetingChatEventListener`. Second, it hands that listener to the chat controller, an `IMeetingChatController` held in `g_chatController`, and checks whether the returned `SDKError` equals `SDKERR_SUCCESS`. The registering call is `g_chatController->SetEvent(g_chatListener)`.

```cpp
MeetingChatEventListener* g_chatListener = nullptr;

g_chatListener = new MeetingChatEventListener();
SDKError err = g_chatController->SetEvent(g_chatListener);
```